The claude-tag-oncall plugin, which gives @Claude oncall skills, is invoked in plain language. Its README states that there are no slash commands in Slack: a user asks @Claude in the channel and the matching skill runs. Writing "@Claude write the postmortem" in an incident channel, for example, runs `incident-postmortem`, and "@Claude run the handoff" runs `oncall-handoff`.